**Send test** is the button that checks a new Claude API OpenTelemetry destination. It is on the destination's page in the Claude Console, which opens after you save. Clicking it produces a message saying either that the destination received the test span or how the delivery failed. As a final check, confirm in your observability platform that the span named `anthropic.test` arrived.